Claude Tag was asked by Anthropic's Hema Thanki to check a marketing document it had drafted in Slack: "@Claude, is everything in this doc factual and correct?" Claude sorted the document's claims into two groups, those verified against public documentation and those that were its own framing, and it flagged the second group for product-lead sign-off. Thanki then supplied two official resources, and Claude rewrote one section to match their approved wording. Anthropic described the exchange on August 28, 2026.